**The shared storage confirmation in Claude artifacts**

The shared storage confirmation is a message Claude shows the first time you use an artifact that has shared storage. It explains that your data will be visible to other people using that artifact. Shared storage means everyone works with the same stored data, such as the scores in a game leaderboard, in contrast to personal storage, where data stays private. Artifact storage is part of the Pro, Max, Ultra, Team, and Enterprise plans on Claude on the web and Claude Desktop.